**Remote tools for a Microsoft Foundry deployment**

A manufacturer runs its parts-lookup assistant on Microsoft Foundry and wants Claude to call tools on a remote catalog server. An engineer has seen a design in which servers are declared once on an agent, and asks whether to plan around it.

That design is Claude Managed Agents. For the MCP connector, which links Claude to remote Model Context Protocol servers without a separate client, Managed Agents support is not listed for Microsoft Foundry. The route available on Foundry is the Messages API, where the connector is in beta for all models.

The engineer therefore builds on the Messages API. Each request includes `mcp_servers` describing the catalog server, a matching `mcp_toolset` in `tools`, and the beta header `mcp-client-2026-11-21` or `mcp-client-2025-11-20`. If the catalog server uses OAuth, the manufacturer's code obtains and refreshes the token and passes it as `authorization_token`.